**So if I want to push JavaScript changes to my Expo app over the air, `eas-update` is the skill in the Expo plugin for Claude that sets it up, yes?**

Yes. The Expo plugin's listing in the Claude plugin marketplace describes `eas-update` as the skill for configuring and using EAS Update, which delivers over-the-air (OTA) JavaScript and asset updates. It works with `expo-updates` and EAS CLI, and the listing marks it as an EAS service (paid). The description says to use the skill when setting up OTA updates or when running commands such as:

```
eas update:configure
```

Checking how a published update is performing is the job of a separate skill in the same plugin, `eas-update-insights`.